`read_group_ids` and `write_group_ids` on a `claude_artifact_sharing_updated` activity in the Compliance API feed (GET `/v1/compliance/activities`) list the admin-managed groups, identified as `rbac_group_…`, whose members hold view or edit access after the change. `previous_read_group_ids` and `previous_write_group_ids` cover the earlier state. Edit access implies view access, so every write group also appears in the read list. The after-change lists reflect standing grants and are populated on every sharing update for an artifact shared with groups, not only when a group grant changed.